Buyers evaluate products by functional categories of their own, so a feature comparison should be organized around those categories and not around how a company's product is architected internally. Once these capability areas are defined, the specific capabilities to compare are listed beneath each one, and every competitor then receives a rating on one consistent scale. That three-step sequence of defining areas, listing capabilities and rating competitors is how the competitive-brief skill in Anthropic's product-management plugin builds its comparison matrices.